# Design note: making a team-versus-solo comparison fair in Claude Managed Agents

The Claude Cookbook notebook "Orchestrator pattern: big models for planning, small models for execution" (published July 2, 2026) compares two arms on one web-research question. The team arm has a Fable orchestrator that plans and Sonnet workers that read pages. The solo arm is one frontier agent.

**What differs.** The notebook lists `claude-fable-5-1` at $10.00 input, $50.00 output and $0.25 cache read per million tokens, and `claude-sonnet-5-5` at $2.00, $10.00 and $0.20. The experiment asks which rate the reading bills at.

**Model and tools.** The solo agent comes from `client.beta.agents.create` in the Python SDK, on the orchestrator's model. Its tool scope equals the workers', with everything disabled except search and fetch:

```python
tools=[{
    "type": "agent_toolset_20260401",
    "default_config": {"enabled": False},
    "configs": [
        {"name": "web_search", "enabled": True},
        {"name": "web_fetch", "enabled": True},
    ],
}]
```

**Verification standard.** A control that checks one source per fact costs less but delivers a lower-rigor product. The solo system prompt therefore demands that each fact be confirmed by two or more independent fetches, namely the authoritative page plus a corroborating source, and fetched again when sources disagree. Memory or a lone source never suffices. The answer cites both URLs, flags every conflict, and closes with the agent auditing each claim for two cited sources.

**Measurement.** Both arms are reported from `client.beta.sessions.threads.list`. A thread object gives its model as `thread.agent.model.id`, its output count as `thread.usage.output_tokens` and its cost as `thread.usage.list_cost`. Grouped by role, these yield orchestrator and worker lines alongside the workers' share of input tokens. Token volumes vary between runs, so a single cost ratio is one sample.